A credentialing specialist at a commercial health plan receives an authorization request from a physician she has never seen. She wonders how an automated review would confirm that this doctor is currently active and which specialty he practices.

The prior-auth skill in Anthropic's anthropics/healthcare repository handles this through the NPI MCP Connector, its tool server for provider verification. An NPI is the 10-digit number that identifies the ordering provider on the request. The connector offers two tools, `npi_lookup_provider(npi="...")` and `npi_verify_credentials(...)`, which serve to verify a provider's credentials, specialty, license state and active status.

For a real NPI, the skill's Intake & Assessment subskill tells Claude to make this call:

```python
npi_lookup_provider(npi="[provided_npi]")
```

After a successful call, Claude is told to display "NPI MCP Connector completed successfully - Provider verified: Dr. [Name] ([Specialty])".